# Decision guide: making Claude Tag quieter

The right control for reducing Claude's replies in Claude Tag depends on how wide the problem is.

**One thread is noisy.** Reply inside that thread, which Claude must already be part of:

```text
@Claude !mute
```

Claude stops replying there and nowhere else. Other threads continue as before, and so do the channel's top level, posts from routines, and service notices. Muting and unmuting require the same access you would need to message Claude in that thread.

**The whole channel gets replies nobody asked for.** `!mute` cannot help, because Claude Tag has no channel-level mute. Sent at a channel's top level, the command only produces a hint:

```text
:mute: Muting works per thread — reply `@Claude !mute` (or `!unmute`) inside the thread you mean.
```

Change the channel's **How Claude participates** setting to **Only when @-mentioned**, which quiets unprompted replies across the channel.

**You want to adjust how Claude works in the channel more broadly.** Run `@Claude !configure` in the channel. Claude replies in the thread with a link to the channel's Configure page on claude.ai, where you can tailor its behavior, for example by editing the channel instructions. The **Configure** link in the footer of any Claude reply opens the same page. `!configure` does not work in Slack Connect channels, which are shared with another company.

**You muted a thread and want Claude back.** Either send `@Claude !unmute` or simply @-mention Claude in the thread with a request; a new request lifts the mute on its own. Sending `@Claude !status` to check on Claude does not lift it, so the thread stays muted afterward.